# Worked Example: Asking Claude About a Past Client Call With Vibe AI

**The situation.** A user took part in a client call on Thursday and now wants to recall its outcome. The user has added the Vibe AI plugin, which is listed in the Claude marketplace, to Claude.

**The condition.** The Vibe AI plugin works from meetings and calls that were captured with Vibe Bot, Vibe Dot or the Vibe AI app. In this example, Thursday's call was captured with one of those three.

**The question.** The user puts the request to Claude in ordinary words. The plugin's listing gives this wording as its own example:

> "what did we decide in Thursday's client call"

**The answer.** According to the listing, the answer to that question comes from the user's Vibe AI record.

**Related questions.** Decisions are one of three things that the plugin pulls from captured meetings and calls. The other two are what was said and what was assigned, so the user's questions about Thursday's call could also cover the discussion itself or the work that was handed out.

**The tools available.** The Vibe AI plugin provides ten tools to Claude:

- `get_meeting`
- `get_meeting_outline`
- `get_memo`
- `get_summary`
- `list_meetings`
- `list_memos`
- `list_summaries`
- `search_meeting_transcript`
- `search_meetings`
- `search_memos`

Four of these names start with `get`, three with `list` and three with `search`.